A lookup table with only `attested`, `changed`, `renewed`, `cleared` and `lapsed` leaves a gap in code that converts Anthropic Compliance API `org_security_control_attestation_updated` activities to Open Cybersecurity Schema Framework (OCSF) 1.6.0, because any other `action` value also has a defined mapping. For such a value, write the `action` itself into `activity_name` and set `type_uid` to `300499`. The matching `activity_id` is `99`, which stands for Other.